Relaying user input on Claude Sonnet 5.5 and Claude Haiku 5.5 uses the `user` message that already carries the tool results. In a Claude Messages API agentic loop, add what the person typed while Claude was working as a `text` block following the final `tool_result` block. A system message is the wrong carrier on these models, since they might ignore one placed right after a tool result.

```json
{
  "role": "user",
  "content": [
    { "type": "tool_result", "tool_use_id": "toolu_01", "content": "12 passed, 0 failed" },
    { "type": "text", "text": "Also update the changelog before you finish." }
  ]
}
```